**Q: Our Claude app's remaining eval failures are scattered: two cases here, one there, all different causes. My instinct is to write a more aggressive fix for the largest one. Good idea?**

Check the arithmetic first. A fix can gain at most what the cases showing that behavior now lose, so a more aggressive patch can't raise the ceiling. When no single failure behavior loses enough score to clear the eval's noise floor (the chance variation between runs), the hill-climbing loop should treat it as a stall and categorize the failures instead of inflating the change.

What lowers the noise floor is more data: more reps (repeat runs of each case) or more cases. Offer those in the round's status message, since the eval set and budget don't change without the user's agreement.